**What does `deployment.md` do in the daily-brief quickstart? It looks like a Markdown note, not a config file.**

It serves as both. The daily-brief quickstart in the anthropics/claude-quickstarts repository runs on Claude Managed Agents as a scheduled deployment, and `agents/daily-brief/deployment.md` is the file that describes that deployment. The YAML frontmatter between the two `---` lines at the top holds the settings: which agent runs, where it runs, when it runs, which memory it gets and what spending cap applies. Everything below the frontmatter is plain text that becomes the first message of every run. In this quickstart that text opens with "Write today's brief." To change the schedule or budget you edit the frontmatter, and to change what the agent is told at the start of a run you edit the body.